**Should my diff script flag delisted companies for ZDR shutoff?**

*I compare each new version of Anthropic's eligibility list with the previous one. My plan is to pull zero data retention from any end customer on our Claude-based platform who disappears.*

Disappearing from the list isn't a trigger for that. If an end customer was eligible when you first served them with zero data retention (ZDR), they stay eligible after coming off the list, unless Anthropic tells you otherwise. Their existing mark on the user profile isn't changed by the new version either.

One model has a specific date to build into your logic. For Claude Opus 5.6, the end customer must be eligible when you first serve them with ZDR on or after February 1, 2027.